**The Miro Plugin for Claude Code**

The Miro plugin, listed in the Claude plugin marketplace, gives Claude Code a direct connection to a user's Miro boards. Its listing describes the access as secure and names what Claude can do with it: read the context of a board, create new boards, generate diagrams, docs and tables, and turn designs into code.

Work starts from a board's URL. Once a user points Claude at any board URL, Claude can read both the structure of that board and its content. From there it can write a summary, shape the material into polished deliverables, or produce working code from the designs that the board holds.

Two kinds of component come with the plugin. The first is the Miro connector, the part that links Claude to the user's boards. It makes that link through the Miro MCP server, and it uses OAuth.

The second is a set of custom skills, each aimed at one kind of task and each named with a leading slash. There are six of them:

- /miro-browse
- /miro-diagram
- /miro-doc
- /miro-table
- /miro-code-spec
- /miro-code-review

The connector is therefore the route by which Claude reaches a board, and the six skills cover what Claude does with a board from Claude Code.